After months of reviewing governance drafts as a member of the Model Context Protocol (MCP) Governance Working Group, a technical writer is thinking about stepping up to run it. She wonders when she could put her name forward and whether someone must ask her first.

Nobody has to. The group's charter lets any WG Member self-nominate, or be nominated by another WG Member, once a Lead seat opens. That happens in three cases: the interim term ends, a Lead steps down, or the group agrees to add a seat.

Two conditions apply. She must meet the Lead requirements set out in MCP's Working and Interest Groups documentation, so she should check those before nominating herself. The group's leadership must also retain sponsorship from at least two Core Maintainers or from one Lead Maintainer.